**I assumed raising a Managed Agents session's budget restarts everything, but one workflow run is still sitting there. I did send an interrupt while the session was capped. What gives?**

A budget update in Claude Managed Agents (beta) resumes the work that the budget paused, and your run was most likely paused by the interrupt. Any workflow run that a `user.interrupt` paused remains paused after you change or remove the budget, even when you sent that interrupt while the session was at its cap. The update produces no `workflow_run.status_running` event for such a run.

Continuing it takes two steps, in this order. First change or remove the budget, because a capped session rejects `user.message` with a 400 error. Then send a `user.message` asking the agent to continue its runs.